Severance, non-competes, or any other terms a user asks about can be pulled from a set of contracts into a table that links to the exact language; the Tabular review artifact in Anthropic's Claude for Legal gallery does this. When the goal is instead to find every clause that departs from a company's standard terms and get it to whoever approves exceptions, the gallery's interactive tool for the job is the Playbook deviation board artifact.